**New to the Claude API here. How are the model names put together? I expected a date at the end, but the newer ones don't seem to have one.**

That's right, the date is gone for newer releases. From the Claude 4.6 generation onward, Claude API model IDs follow this dateless pattern:

```text
claude-{name}-{major}[-{minor}]
```

The `{name}` part is the model name, such as `sonnet` or `opus`, and it's followed by the major version and then the minor version, all joined with hyphens. The square brackets mean that the minor segment is optional. Claude Sonnet 4.6 is therefore `claude-sonnet-4-6`, and the Opus releases 4.6, 4.7 and 4.8 are `claude-opus-4-6`, `claude-opus-4-7` and `claude-opus-4-8`. Snapshot dates appear in IDs of models released before the 4.6 generation.